**I've been calling `claude-fable-5-1` for a while, and I keep hearing people mention "aliases" and "pinned snapshots" for Claude models. Where is that naming explained properly?**

The Claude Platform page titled "Model IDs and versioning" is the place to go. It explains how model IDs, aliases, and pinned snapshots work for Claude models:

https://platform.claude.com/docs/en/about-claude/models/model-ids-and-versions

A model ID is the string that identifies a model, and it can differ by platform. Claude Fable 5.1 is `claude-fable-5-1` on the Claude API, Microsoft Foundry, Claude Platform on AWS, and Claude Models on Google Cloud (both Google managed and Anthropic managed). On Amazon Bedrock it is `anthropic.claude-fable-5-1`, and on Amazon Bedrock (bedrock-runtime) it is `global.anthropic.claude-fable-5-1`.